**Finding which feature a message thread rejected**

Some features can't be combined with the `thread` field, which enables server-held conversations on the Claude Messages API (message threads beta, header `message-threads-2026-08-12`). To learn which one caused a 400, read `error.details.unsupported`, keeping in mind that it isn't always there. For a feature name your code knows, either drop the feature or drop `thread`. For an unfamiliar value, the fallback is to resend with `thread` left out. All of this applies when the `error_code` is `thread_unsupported_request`.